Service manuals for several hundred furnace and heat pump models sit on a shared drive at an HVAC dispatch company. The developer of its technician helper, which runs on `claude-sonnet-5-5`, has included summaries of only the ten most common units, assuming every extra page would make each request more expensive.

Agent Skills removes that trade-off. A Skill is a directory with a `SKILL.md` instruction file plus any files bundled beside it, and a bundled file consumes no tokens until Claude accesses it. Unused material carries no context penalty, so there is no practical limit on how much goes in: comprehensive API documentation, large datasets and extensive examples all fit. She can bundle every manual and reference them from `SKILL.md`. A manual does cost tokens once it is read. On the Messages API she lists the Skill's `type` and `skill_id` in `container.skills` and includes the code execution tool.